While reviewing the setup for a podcast transcript summarizer on Azure Kubernetes Service, a developer notices the number `7500` in a setting he never typed. He connected the pods to the Claude API through the Claude Console's **Connect workload** wizard and wants to know whether the value needs changing.

That number is `max_jwt_lifetime_seconds` on the federation issuer, Anthropic's record of the Entra tenant in Workload Identity Federation. It limits the accepted span between a token's `iat` and `exp` claims. The wizard's **Microsoft Entra** tile sets it to `7500` seconds, slightly more than 2 hours.

Pods using Entra Workload Identity on AKS present Entra tokens obtained through the `client_credentials` grant, and by default those last between 60 and 90 minutes. The wizard's value covers that range. It stays sufficient provided nothing in the tenant extends token lifetimes past it and no managed identity workloads share the issuer.